**Q: Our company runs Claude Desktop through Amazon Bedrock. I assume I just follow the normal steps for running Claude Code on a remote box over SSH?**

No, the standard steps aren't the ones for your setup. When an organization runs Claude Desktop on a third-party provider, and Amazon Bedrock is one example, SSH sessions are set up by following a separate third-party SSH guide. An SSH session is the feature that runs Claude Code on a remote machine, such as a dev box or a cloud VM, while you work in Claude Desktop on your own computer. Because your organization uses Bedrock, go to the third-party SSH guide to configure it.